**Q: On AWS my workload picks up an identity token from its environment. Where does Okta put the token for Claude API federation?**

Okta doesn't put it anywhere. With Workload Identity Federation (WIF), a workload trades an identity provider's signed JSON Web Token (JWT) for a short-lived Anthropic access token. The platform-native providers, AWS, Google Cloud and Kubernetes, make their token available inside the runtime, through either a projected file or a local metadata endpoint. Okta offers no such mechanism, so fetching the token is your code's job. Call the `/v1/token` endpoint of your Okta custom authorization server, take the JWT it returns, and give that JWT to the Anthropic SDK as the identity token. In the Python SDK, that means passing a token-fetching function to `identity_token_provider`.